Updating the contents of a Secret is not the last step of a connect token replacement, because the tunnel client of a Claude Enterprise MCP tunnel reads its token at startup. On a Helm install whose Secret is filled by a secrets tool, keep the existing Secret, verify that the new token has arrived in it, and then restart the pods. Wait for the old pods to disappear and the new ones to report Ready. The restart comes from applying any different value for `tunnel.tokenVersion`.